`inference.region` (`CMA_INFERENCE__REGION`) gives a self-hosted Claude Managed Agents server the AWS Region, or the location in Google Cloud's Agent Platform, and applies only to the `bedrock` and `vertex` providers. It is required with `vertex`. With `bedrock` it is optional, and leaving it out means using the Region that the AWS SDK's default chain finds. A companion setting for `vertex` only, `inference.project_id` (`CMA_INFERENCE__PROJECT_ID`), names the Google Cloud project that calls are made in. It is required unless the Google credential names a project.